Getting a system prompt into the Claude prompt cache before any user arrives takes one Python call that asks for zero output tokens. Copy the `thinking` and `effort` settings from production requests, because both are rendered into the prompt and mismatched values can write an entry that real traffic never hits. Adaptive thinking and high effort below are sample values for Claude Opus 5.6:

```python
client.messages.create(
    model="claude-opus-5-6",
    max_tokens=0,
    thinking={"type": "adaptive"},  # match real traffic
    output_config={"effort": "high"},  # match real traffic
    system=[{
        "type": "text",
        "text": SYSTEM_PROMPT,
        "cache_control": {"type": "ephemeral"},
    }],
    messages=[{"role": "user", "content": "warmup"}],
)
```

This `max_tokens=0` request is a pre-warm.